**Ticket log: "connector not connected" after a pilot sign-in through an MCP tunnel in Claude Enterprise**

*Background.* A team runs an MCP tunnel so that Claude can reach an internal MCP server. Its connector in claude.ai uses OAuth with **Tunnel OAuth configuration**, a connector setting that holds the authorization server's URLs.

*09:10, reporter.* "I entered my credentials and closed the window. The connector doesn't show as connected. Should we change the tunnel's configuration?"

*09:25, support.* "Hold off on changes. The sign-in check takes two actions from a member: signing in and approving access. The connector shows as connected in claude.ai after both. You've described only the first, so please connect again and complete the approval."

*09:40, reporter.* "Done. I signed in and approved access, and it still isn't connected."

*09:50, support.* "That counts as a failed check. The next step is to match what you saw against the sign-in troubleshooting entries for Claude Enterprise MCP tunnels. Send me the exact symptom, and I'll look for the entry."

*10:05, support, note to the tunnel operator.* "Two sets of settings exist here, and they live in different places. The tunnel is configured through proxy settings and chart values, which you manage. The **Tunnel OAuth configuration** values belong to the connector and can't be changed after it is added. To correct one, an Owner removes the connector and adds it again, and each member then has to connect again. We'll let the troubleshooting entry decide whether either set needs attention."